Tomás builds a shipment-tracking agent in Python. He let the script that Claude writes call his warehouse lookups, then deleted his own dispatch code, assuming that the lookups now ran elsewhere. The response comes back with `stop_reason` `tool_use` and nothing happens.

He is using programmatic tool calling (PTC) in the Claude API, where Claude writes code that calls tools from the code execution environment. The client still executes those tools. The Claude Cookbook's PTC tutorial of November 24, 2025 (Anthropic Python SDK >= 0.72, beta messages API with `advanced-tool-use-2025-11-20`) loops over the response content, reads each tool call's name, input and ID, and runs the matching local function:

```python
if response.stop_reason == "tool_use":
    for block in response.content:
        if isinstance(block, BetaToolUseBlock):
            tool_name = block.name
            tool_input = block.input
            tool_use_id = block.id
            result = tool_functions[tool_name](**tool_input)
```

Here `tool_functions` maps tool names to his Python functions. The results then go back through the Claude API.